Marisol runs a two-person illustration studio. When clients ask whether she uses AI, she finds that "yes" and "no" both feel wrong, because she uses it for some jobs, avoids it for others, and uses it in quite different ways from one project to the next. She wants names for those differences.

Lesson 7 of the Claude Academy course "AI Fluency for Creative Work" supplies them. The lesson is titled "AI roles as Delegation outcomes," and it names five common outcomes of a Delegation decision: No AI, Consultant, Tool Builder, Co-Creator and Medium. Leaving AI out is on that list as an outcome in its own right. Marisol can take the lesson, learn to tell the five apart, and then map each place where AI touches her studio's work to the role it occupies.